Before `ant beta:sessions create` can start a Claude Managed Agents session, the agent and the environment must already exist. The `ant` CLI command takes the agent's ID in `--agent` and the environment's ID in `--environment-id`, and this example adds a `--title`:

```bash
ant beta:sessions create \
  --agent agent_011CYm1BLqPXpQRk5khsSXrs \
  --environment-id env_01595EKxaaTTGwwY3kyXdtbs \
  --title "Summarization task"
```

The sample JSON response for this call includes the new session's `id` along with `"status": "running"`.